**Q: My MCP server can match thousands of file paths for a URI template. I was planning to return the whole lot and let the client sort them. Any problem with that?**

Two problems. The Model Context Protocol (MCP) 2026-07-28 specification caps the `values` array of a `completion/complete` response at 100 items, so thousands will not fit in one response. Ordering is also the server's job, since completion values are returned ranked by relevance. Rank your matches, send at most the top 100, and, if you want to signal that the list was cut, use the optional `total` count of matches and the optional `hasMore` flag.